**Application Default Credentials in the Claude Code wizard**

Application Default Credentials are the Google Cloud credentials that Claude Code uses when it calls Claude on the Google managed service. In Claude Code's Google Vertex AI (Agent Platform) login wizard, choose Application Default Credentials from `gcloud` when asked how you authenticate to Google Cloud. Then give the wizard your Google Cloud project ID and a region such as `global`. The credentials are created beforehand with this command:

```bash
gcloud auth application-default login
```